Standard usage tiers on the Claude API (Start, Build and Scale) all pay the listed model prices, and no volume discount is built into them. High-volume users might be able to get one, but each case is negotiated individually. Enterprise customers can email sales@anthropic.com for custom pricing. Academic and research discounts might be available as well, with no guarantee that they are.